A developer at a translation platform is writing the handler for a Claude Platform organization webhook. The event is `user_profile.program_status_updated`, which signals that a customer's Enterprise Frontier Safeguards (EFS) status might have changed. His first draft updates the database straight from the event, and he wonders whether that could store a stale status.

The handler should fetch the current state. On each event, it reads `data.user_profile_id`, retrieves the user profile with that ID, and acts on the profile's `programs.efs` (`Programs.Efs` in C# and Go). That status can be newer than the event. If `programs.efs.status` is `rejected`, for instance, the platform moves the customer's traffic off EFS.

The retrieval can also return a 404 error. On this request, a 404 means the user profile was deleted, so the handler records a deletion.